RFC1918 defines the private ranges `10.0.0.0/8`, `172.16.0.0/12` and `192.168.0.0/16`, and by default these are the only addresses that the proxy of an MCP tunnel on Claude Platform (research preview) dials. The limit protects against SSRF (server-side request forgery). When an upstream MCP server resolves to an address beyond them, the proxy logs `IP validation failed: <ip> is not a private address`. A legitimate address can be covered by the narrowest CIDR in `upstream.allowed_ips`, which replaces the default ranges rather than extending them.